The Greptile plugin does more than surface review comments in Claude Code: it also lets users define and manage custom coding standards and patterns for their organization. Greptile itself is an AI-powered code review agent that works with GitHub and GitLab, and the plugin is listed on the claude.com marketplace.